A site reliability engineer has a script that starts Claude Code with a list of permitted tools, written as separate words after the flag. After an update, the script stops before Claude Code even opens.

The cause is a change in Claude Code 2.1.333: `--allowedTools` and `--tools` now stop the launch on some lists that are given as several values. The fix is to put the whole list into one value, quoted and separated by commas:

```bash
claude --allowedTools "Read,Edit,Write"
```

The change applies to some such lists rather than all of them, so another script with a split list might still start. The changelog's advice is to put the list in one value, and the engineer rewrites each `--allowedTools` and `--tools` list in her scripts that way.